Two odd results show up on a dental lab's Claude cost page after a refactor. The view for crown work is empty, and the view for unlabeled work shows the organization's entire usage.

Both trace back to a typo. The lab's project tag key is `product`, but the requests now send `prodcut`:

```
tags[claude_project][prodcut][]=crowns
tags[claude_project][prodcut][]=
```

When a Usage and Cost Analytics API filter names a key that the organization hasn't created, a value on that key matches nothing, which explains the first request. An empty entry, normally used to find usage with no value for a tag, matches all usage on such a key, which explains the second. Restoring `product` fixes both views. Project tag filters are in beta under the header `analytics-usage-cost-2026-08-24`, and their keys and values can appear in request logs.